Omar, a financial analyst, asks Claude in Cowork to run a script that merges a year of spreadsheets. The job takes about six minutes, and it used to die partway, so he had been splitting the data into small batches by hand.

Claude Desktop v6.6395.0 (2026-11-17) made that workaround unnecessary. From that release, a shell command in Chat and Cowork could run for up to 600 seconds. Previously, with the managed configuration key `mcpToolTimeoutSec` unset, a command stopped after about 3 minutes.

The key still mattered as a cap. If `mcpToolTimeoutSec` was set and lower than 600, the command's limit was that lower value. A higher value did not extend a shell command past 600 seconds. If Omar's script still stopped early after updating, his administrator needed to check whether the key held a smaller number.